**Implementing every Zoom Video SDK delegate method**

Every method of `IZoomVideoSDKDelegate`, the delegate in the Zoom Video SDK for Linux, should have an implementation, even when that implementation is only an empty stub. The partner-built Zoom plugin for Claude words the advice as "Implement ALL delegate methods (even empty stubs)." Its "Common Build Errors" guide gives this as the solution to the error that missing implementations cause: "pure virtual method called".